**Q: I'm about to send my first patch to anthropic-sdk-python. Is there a house rule for naming constants, and can I just type a default value straight into a function signature?**

The repository's contributor guide, CLAUDE.md, covers both. Names should say what a thing means, not how it is built. Its example is the set of errors that retry loops catch: the guide wants `TRANSIENT_ERRORS`, not `RETRYABLE_EXCEPTION_TUPLE`.

For defaults, use the named constant. A default that appears in a signature or a docstring refers to the constant, not to a copy of its value. The guide's own `RetryConfig` example follows the same pattern on a class attribute:

```python
max_retries: int = DEFAULT_MAX_RETRIES
```